Tokens are the pieces of text that Claude models process, and their number for a given text depends on the model's tokenizer, the language and the type of content. A newer tokenizer, used by Claude 4.7 and later models and by Claude Mythos Preview (`claude-mythos-preview`), yields approximately 30 percent more tokens for the same text than earlier models do. For the count of a specific request on a specific model, use Token counting with that model's ID.